A coworking operator closed its riverside location, and the owner retired that choice in claude.ai. The developer's sync still finds "Riverside" on old Claude projects, resends it there without trouble, and can't put it on a fresh project.

All three results follow the archiving rules for project tags in the Admin API (beta, header `ce-project-tags-2026-10-09`). A tag pairs a tag key, such as location, with a value. Archiving either one changes no project: projects keep their tags, and the API goes on returning them.

Sending a value that a project already has changes nothing and always succeeds, even when the key or the value is archived. An archived value can't be set on a project that doesn't already have it. The sync can leave old projects in its routine and needs a different location value for new ones.